Tracking which phase a workflow run is in takes two events in the Claude Managed Agents beta, both available when the session's agent uses dynamic workflows. Entry into a phase is reported with the run's `workflow_run_id` and a `workflow_run_phase_id`, in an event named `workflow_run.phase_started`. Exit from a phase is reported with three fields, `workflow_run_id`, `workflow_run_phase_id` and `phase_started_id`, in `workflow_run.phase_ended`. SDK spellings of the phase ID vary: Java has `workflowRunPhaseId`, PHP has `workflowRunPhaseID`, and C# and Go have `WorkflowRunPhaseID`.